**A plain-text answer that still used container time**

A user includes a CSV file, asks a question that needs no computation, and the reply from `claude-opus-5-6` contains only text. No sandbox command ran, but the request still counts toward billed execution time on the Claude API. The reason is that files in a request are loaded onto the container in advance. This is how the code execution tool is charged when it is billed by time, meaning that `web_search_20260209`, `web_fetch_20260209` and their later versions are absent from the request.